**Headers and fields that must survive the proxy**

Some of the headers and fields in a Claude Code request have to be forwarded by the proxy that sits in the middle. This requirement applies when an organization routes Claude Code through its own proxy on the way to the model provider, a setup called an LLM gateway. A team operating such a proxy can find the required headers and fields, along with the rest of what Claude Code transmits, in the gateway compatibility guide for Claude Code.